Restrict organization creation is a setting under Security on the Organizations page of the parent organization console at admin.claude.com. Turned on, it stops anyone on the company's verified domains from creating a new Claude organization, and that includes a personal account. It is part of centralized management, in beta on Enterprise plans. The Security page in the console's side menu is a different place, which lists each organization's HIPAA status.